**How to check whether Anthropic started an organization data export in Claude Enterprise**

Claude Enterprise audit logs record organization data exports, including whether Anthropic began them. Audit logs are available to Enterprise organizations only, and an Owner or Primary Owner must request them.

1. Open Organization settings > Data and Privacy and click "Export logs". An organization that runs Claude Desktop on a third-party provider (3P) and manages it from the Enterprise Admin Console has no such page; it uses the "Export logs" button under Compliance, on the Telemetry & updates page under Desktop 3P.
2. Wait for the email with the download link. It may be delayed while logs from the past 180 days are aggregated, and the link stays active for 24 hours.
3. Search the `event` column for `org_data_export_started`, which marks the beginning of a data export, and `org_data_export_completed`, which marks its end. These two events were added on July 15, 2025.
4. Read `event_info` on either row. The field `initiated_by_anthropic` is a yes/no answer to whether Anthropic started the export, and `export_type` describes it as all organization data.
5. Use `created_at` to see when each row was written.

Filtering by entity won't find these rows, because neither export event has an entity type. They differ in this from an event such as `file_uploaded`, added on 2024-09-04, which records an uploaded file under the entity type `file`.

Organizations with customer-managed encryption keys can't use the "Export logs" button. Their audit log events are available in the Compliance API.